**Q: For a cheap first screen of Claude model, effort and thinking combinations, can I grab a handful of easy tasks from my eval so it finishes quickly?**

A subset is right, but not that one. In a measured latency search, the quick first pass screens configurations (combinations of model, effort and thinking) before any gets the full eval, and its subset has to meet three conditions. It is stratified. It is large enough for the latency percentile you chose to measure. It keeps the hardest tasks.

Write the subset into your decision rules before the first comparison, together with the margin under the quality bar that will drop a configuration.